**The 7-day response period for a Safety Case**

A Safety Case has 7 days in which you must respond to it. That period holds even when you can't read the flagged message through the Safety Cases API. In that situation you investigate with the message's Transcript from the workspace's Case bucket, or with your own logs if there's no Transcript, and you respond within the same 7 days either way.